**Q: I assumed the order doesn't matter as long as both calls happen, so I start authentication in the Zoom Windows Meeting SDK and attach my listener on the next line. Is that fine?**

That order is the one that the Zoom plugin's troubleshooting guide marks as wrong. The listener must be registered with `authService->SetEvent(authListener)` first, and `authService->SDKAuth(authContext)` comes after it. Calling `SetEvent()` after `SDKAuth()` is too late for the callbacks to work. The guide shows both versions:

```cpp
// CORRECT: Set listener before SDK actions
AuthServiceEventListener* authListener = new AuthServiceEventListener(&OnAuthComplete);
authService->SetEvent(authListener);
authService->SDKAuth(authContext);  // Now callbacks will work

// WRONG: Set listener after
authService->SDKAuth(authContext);
authService->SetEvent(authListener);  // Too late!
```

Swapping your two lines gives you the correct pattern.